**Reading, editing or removing one memory (Anthropic Python SDK, beta)**

An individual memory is identified by its own ID together with the ID of its memory store, at /v1/memory_stores/{memory_store_id}/memories/{memory_id}. Reading it (GET) or editing it (POST) yields a `BetaManagedAgentsMemory`, and removing it (DELETE) yields a `BetaManagedAgentsDeletedMemory`. In Python the memory ID goes first, and the store ID must be written as `memory_store_id=...`, because the signature is `(memory_id, *, memory_store_id, **params)`. The Anthropic Python SDK names the beta methods `retrieve`, `update` and `delete` on `client.beta.memory_stores.memories`.

```python
removed = client.beta.memory_stores.memories.delete(
    memory_id, memory_store_id=memory_store_id, **params
)
```